Three scopes grant read access to a plugin marketplace by ID in a Claude Enterprise organization. On an Admin API key, `read:plugins` is enough, and so is `read:org_audit`. On a Compliance Access Key, the scope is `read:compliance_org_data`, which is not accepted unless the Compliance API is enabled at the time. These are the accepted credentials for the Claude API's Get Plugin Marketplace endpoint, `GET /v1/organizations/plugin_marketplaces/{marketplace_id}`, in the Plugins API.